**Rewriting weak bug reports about an Agent Skill**

When an existing Agent Skill (instructions for Claude kept in `SKILL.md`) underperforms, the report goes to Claude A, the Claude instance that helps refine the Skill. The evidence comes from Claude B, a separate instance with the Skill loaded. Improvement keeps the hierarchical pattern used at creation: refine with Claude A, test with Claude B, observe Claude B, and carry the insights back. Three weak reports show what to fix.

**Weak:** "The Skill doesn't work. Make it better."
**Better:** Paste in the current `SKILL.md` and state the observation: "I noticed Claude B forgot to filter test accounts when I asked for a regional report. The Skill mentions filtering, but maybe it's not prominent enough?" Claude A now has the text, the task, and the missed rule.

**Weak:** "It passed my made-up scenario, so nothing needs changing."
**Better:** "I gave Claude B actual tasks from our workflow, and here is where it struggled." An existing Skill is improved through real tasks rather than test scenarios. Testing on related use cases with a fresh instance is the step for a newly created Skill.

**Weak:** "I applied the suggestion, so the issue is closed."
**Better:** "I applied the suggestion and tested Claude B again on similar requests." For an overlooked rule, Claude A might recommend stronger language ("MUST filter" instead of "always filter"), a reorganization that makes rules more prominent, or a restructured workflow section. Whichever refinement you apply, another test with Claude B follows it.